The approval policy is the middle step of an automated increase-request flow built on the Claude Enterprise Spend Limits API. The job lists pending requests for a higher spend limit, applies the policy, and then approves or denies each request. The policy itself is logic that your organization writes. A sample rule looks at the member's current `amount`, meaning their effective cap: below a threshold the request is approved automatically, and larger caps are routed to manual review.